**Helm and Docker Compose verification results compared**

Helm verification of a Claude Enterprise MCP tunnel expects three results, and Docker Compose verification expects two of them. On Helm, every pod shows `2/2` under `READY`, the `relay authenticated` lines in the tunnel client's log list your route names, and the log has no `at capacity` line. A Docker Compose install is judged on the route names and the missing `at capacity` line only. A `relay authenticated` line shows that Anthropic accepted the connect token.